**Recovering from `The connection to Claude Code ended`**

When the Claude Code VS Code extension displays `The connection to Claude Code ended`, send your message again. That next message starts a fresh `claude` process, which resumes the conversation. If the notice comes back, open a terminal in the same project and run:

```bash
claude
```

A failure that keeps ending the process usually reproduces there and prints its real error message.